**The agent handed control back to my code with `stop_reason: requires_action`. That seems like the perfect moment to slip in extra instructions or the next task, right?**

It's generally the wrong moment. In Claude Managed Agents (beta), `requires_action` means the session is waiting on your client, and in that state it accepts only settle events, the ones that resolve what it's waiting for. A `user.message` meant to steer the running outcome (the task being graded against your rubric) comes back as a 400, and so does a chained `user.define_outcome`.

One exception covers steering. If the session uses async tools, the `user.message` is usually accepted at `requires_action`. "Usually" is not a guarantee, so keep handling the 400. The exception applies to the steering message only, not to defining another outcome.